**Run directly on this PC** lets Claude Science code on Windows use your Windows software, all your cores, or your NVIDIA GPU. Files are less protected than in the default virtual machine: malicious code could reach them, and code can permanently delete files in folders you add. It needs Claude desktop app version 19.28495 or later and Windows 11 24H2 or later with the November 2026 update. Arm PCs need the app's Arm version, 19.39161 or later, and Windows 11 26H1 isn't supported there yet. On Team and Enterprise plans, an Owner must allow it. Connecting to WSL (Windows Subsystem for Linux) is the alternative for large files, large jobs, or your NVIDIA GPU.